An IT administrator at a small architecture firm has been handed a server address by a contractor and asked to make Zoom send meeting notifications there. She doesn't write code and wants to do it in a browser.

She needs a webhook event subscription, which pairs an endpoint URL with the Zoom events to report. The webhooks reference of the partner-built Zoom plugin, in Anthropic's knowledge-work-plugins repository, recommends the Zoom Marketplace portal for setup and lists five steps:

1. Go to the app in Marketplace at marketplace.zoom.us.
2. Navigate to **Feature** → **Event Subscriptions**.
3. Add a subscription name and the endpoint URL.
4. Select the events to subscribe to.
5. Save and activate.

The contractor's address goes in at step 3. The reference requires it to be an HTTPS endpoint that is publicly accessible.